**`estimated_overage_spend` scope and method.** In the Claude API's beta Get Skill Usage endpoint (`GET /v1/organizations/analytics/skills`), this field covers overage only. Usage covered by included seat allowances bills nothing and allocates $0 here. The attribution method depends on the product: Claude Code, Cowork and Office Agent spend uses request-level skill attribution, and claude.ai chat spend is approximated in proportion to skill-invoking messages. The result is an estimate and not a billing number. Calling the endpoint takes a Claude Enterprise plan and the `read:analytics` scope.